**Worked example: background tests after every file change in Claude Code**

The goal is to run `npm test` whenever Claude writes or edits a TypeScript or JavaScript file, without making Claude wait. The tool for this is an async hook, a command hook that Claude Code runs in the background.

Save this as `.claude/hooks/run-tests-async.sh` and run `chmod +x` on it:

```bash
#!/bin/bash
INPUT=$(cat)
FILE_PATH=$(echo "$INPUT" | jq -r '.tool_input.file_path // empty')

if [[ "$FILE_PATH" != *.ts && "$FILE_PATH" != *.js ]]; then
  exit 0
fi

RESULT=$(npm test 2>&1)
EXIT_CODE=$?

if [ $EXIT_CODE -eq 0 ]; then
  MSG="Tests passed after editing $FILE_PATH"
else
  MSG="Tests failed after editing $FILE_PATH: $RESULT"
fi
jq -nc --arg msg "$MSG" '{hookSpecificOutput: {hookEventName: "PostToolUse", additionalContext: $msg}}'
```

The script takes the hook input from stdin, pulls out the file path, and exits 0 for anything other than `.ts` or `.js` files. Its last line prints the JSON response, and nothing else goes to stdout. That matches the output rule for async hooks: the response stands alone on stdout, or occupies one line of its own when other text is printed too. Responses spanning several lines need Claude Code v2.1.295 or later.

Register the script in `.claude/settings.json` at the project root:

```json
{
  "hooks": {
    "PostToolUse": [
      {
        "matcher": "Write|Edit",
        "hooks": [
          {
            "type": "command",
            "command": "${CLAUDE_PROJECT_DIR}/.claude/hooks/run-tests-async.sh",
            "args": [],
            "async": true
          }
        ]
      }
    ]
  }
}
```

When the script exits, Claude Code passes `additionalContext` to Claude on the next conversation turn. The `systemMessage` field is delivered the same way, with repeated `SessionStart` output as the exception. Neither field's text appears in your terminal, so a "Tests failed" message reaches Claude without being shown to you.